**Questions and answers: what changed between Claude API versions**

*What did version `2023-06-01` change in streaming?*
It brought a new format for server-sent events (SSE). Each completion event began carrying only the new text, as in `" is"` followed by `" Claude."`, where the older format repeated everything so far, as in `" Hello my name is"` followed by `" Hello my name is Claude."`. All events became named events instead of data-only ones, and `data: [DONE]` was dropped as unnecessary. Responses also lost the legacy `exception` and `truncated` values.

*Where can version `2026-10-21` be used?*
It is available on the Claude API, Microsoft Foundry, Claude Platform on AWS, and both the Anthropic managed and Google managed forms of Claude Models on Google Cloud. Amazon Bedrock offers it for Claude 4.7 and later models.

*Which Admin API fields for role-based access control (RBAC) changed in `2026-10-21`?*
Groups expose `role_ids` in place of `roles`, and roles expose `display_name` in place of `name`. Group members carry `rbac_group_id` in place of `group_id`, as does the response to removing a member.

*Did Admin API rate-limit responses change in `2026-10-21`?*
Yes. `group_type` is gone from organization and workspace rate-limit entries and from the response to setting a workspace's rate limits. The value to read is `group.type`.

*What does `2026-10-21` mean for Claude Enterprise Analytics API clients?*
Per-user usage and cost reports identify the user's email as `actor.email_address`, and `actor.email` no longer appears. In the activity summaries response, `data` replaces `summaries`.